**Nudge versus stop: what are my options while a Claude Managed Agents outcome is running?** Our operators want both buttons.

Each button maps to one event in Managed Agents (beta), where an outcome is a goal graded against a rubric.

For the nudge, send `user.message`. It directs the agent's work as it progresses, and it's optional: left alone, the agent iterates by itself until it succeeds or runs out of iterations.

For the stop, send `user.interrupt`. Work on the current outcome pauses, and `span.outcome_evaluation_end` reports `interrupted` in its `result` field (`Result` in C# and Go). That happens even when the grader hadn't started evaluating yet. You can then start a new outcome in the session.